In the clinical-note-extract skill from Anthropic's anthropics/healthcare repository, `not_mentioned` is the `null_reason` given when a clinical note contains no candidate span for a schema variable. A candidate span is a piece of note text that answers the variable. With zero candidates, the extraction step emits this entry, with the variable's name in place of the dots:

```json
{"name": "...", "value": null, "null_reason": "not_mentioned"}
```